**Troubleshooting: moving a Get Workspace call to AWS or Google Cloud**

**Situation.** A curl command for the Claude API's beta Get Workspace endpoint was written for one platform and now has to run on another. Compare it with the form for the target platform.

**Claude Platform on AWS**

```bash
curl https://aws-external-anthropic.$AWS_REGION.api.aws/v1/organizations/workspaces/$WORKSPACE_ID \
    -H 'anthropic-version: 2026-10-21' \
    --aws-sigv4 "aws:amz:$AWS_REGION:aws-external-anthropic" \
    --user "$AWS_ACCESS_KEY_ID:$AWS_SECRET_ACCESS_KEY" \
    -H "x-amz-security-token: $AWS_SESSION_TOKEN" \
    -H "anthropic-workspace-id: $ANTHROPIC_AWS_WORKSPACE_ID"
```

- `$AWS_REGION` is used twice, once in the host name and once in the `--aws-sigv4` string that turns on AWS SigV4 signing.
- `--user` joins the access key ID and the secret access key with a colon.
- The session token travels in `x-amz-security-token`.
- The path uses `$WORKSPACE_ID`, while the `anthropic-workspace-id` header uses a separate variable, `$ANTHROPIC_AWS_WORKSPACE_ID`. Check that both are set.

**Google Cloud (Anthropic managed)**

```bash
curl https://claude.googleapis.com/v1/projects/$ANTHROPIC_GOOGLE_CLOUD_PROJECT/locations/global/claudeOrganization/invoke/v1/organizations/workspaces/$WORKSPACE_ID \
    -H 'anthropic-version: 2026-10-21' \
    -H "Authorization: Bearer $(gcloud auth application-default print-access-token)"
```

- The URL contains `v1` twice, before `projects` and again after `claudeOrganization/invoke`.
- The location segment is `locations/global`.
- The Bearer value comes from `gcloud auth application-default print-access-token`, not from `$ANTHROPIC_API_KEY`.

**Is an Anthropic header missing?** Get Workspace lists `anthropic-version` (a string) and `anthropic-beta` (an array of `AnthropicBeta` values), and it marks each one optional. Neither command above sends `anthropic-beta`.